A bird-sighting aggregator keeps `claude-fable-5-2` on a short list of birding sites. Its Python driver's request hook blocks links that lead elsewhere. The developer reports each block, then searches the structured tab state for the blocked addresses and finds nothing.

That's how the SDK browser toolset (beta, Python and TypeScript) handles it. The driver adds one `anthropic.tools.browser.BetaNavigationRefused()` to `state_changes` for each blocked navigation; TypeScript uses `{ type: "navigation_refused" }`. A refused navigation isn't an API state change, so it doesn't go into the `browser_state` block, the block built from the driver's state report.

Instead, the SDK writes one line of text outside that block. The single line stands for all the refused navigations in the report, whether there was one or six, and it contains no URL. Claude learns from it that navigation was refused, not which address was involved.